**I've been treating `repository_limit_exceeded` in Claude Tag as purely a cap on how many repositories a Bundle can hold in total. Correct?**

That is only half of it. In the beta Claude Tag organization API, `repository_limit_exceeded` means the update adds an entry and either the request or the Bundle would hold more than the limit. The request itself can be what goes over, as well as the Bundle being updated. The error has HTTP status 400, and its details object is `BetaRepositoryLimitExceededErrorDetails`, whose only field is `error_code: "repository_limit_exceeded"`. It has no `repositories` array, unlike the details of `repository_not_available`, which list the entries that name nothing available to the organization.